**Questions and answers: from eval concepts to Python code for Claude**

These answers draw on the Claude Cookbook recipe "Building evals" (March 3, 2024) and use the Anthropic Python SDK.

**What pieces does an eval need?**
Typically four: an input prompt fed to the model, the output the model produces, a "golden answer" that the output is compared against, and a score from a grading method that represents how the model did on the question.

**Which of those do I write ahead of time?**
You write the inputs and the golden answers. The recipe stores them as a Python list of dictionaries, each pairing one input with its golden answer. Its task asks how many legs an animal has:

```python
eval = [
    {"animal_statement": "The animal is a human.", "golden_answer": "2"},
    {"animal_statement": "The animal is a snake.", "golden_answer": "0"},
]
```

Outputs come from running the prompts through the model, and scores come from grading.

**Does the dataset have to live in Python code?**
No. In practice it might be a jsonl or csv file instead.

**What if I have no dataset?**
Writing questions and golden answers can be quite time consuming without an existing dataset or a non-manual way to build one. The recipe suggests considering Claude to generate the questions.

**What setup is needed before generating outputs?**
Install the package with `%pip install anthropic` in a notebook, then create a client and name the model to evaluate:

```python
from anthropic import Anthropic
client = Anthropic()
MODEL_NAME = "claude-opus-4-8"
```